Reading, changing or removing one memory through the Claude Platform's beta Bedrock API requires both the store's identifier and the memory's own. The path is `/anthropic/v1/memory_stores/{memory_store_id}/memories/{memory_id}`, where `GET` is Retrieve a Memory, `POST` is Update a Memory and `DELETE` is Delete a Memory. Adding a memory to a store or listing its memories needs only the store's identifier, at `/anthropic/v1/memory_stores/{memory_store_id}/memories`, with `POST` for Create a Memory and `GET` for List Memories.